**Converting contract characters to tokens**

*I've got character counts for my agreements. What ratio did Anthropic use to get tokens in its legal summarization estimate?*

It used about 1 token per 2.8 characters. The ratio was measured by running Anthropic's example summarization prompt on its sample sublease agreement. That request consumed about 105,000 input tokens on Claude Opus 5.5 and about the same number on Claude Haiku 5.5.

The cost estimate then applies that rate to an agreement of 300,000 characters and lists 108,000 input tokens per agreement for both models. Keep in mind that the ratio comes from one sample document on those two models. For Claude Opus 5.6, the Claude Opus 5.5 figures are a guide, but token counts can differ.